The disappearance of sampling arguments from the `anthropic` Python SDK 1.x signatures does not settle whether the Claude API will honour them. That answer comes from the API version and the model. If the request sends `2026-10-21`, then `temperature`, `top_p` and `top_k` are rejected for every model, with no exception. If it sends `2023-06-01`, the parameters still exist, and some models accept them while others refuse.